**Choosing how a self-hosted Claude Managed Agents server reaches your model gateway**

A model gateway is a service that you run and that receives the server's model calls. The right setup depends on which requests the gateway accepts, so settle that question before editing any settings.

*Does the gateway take the same requests as the Claude API, with one long-lived credential?* In that case, leave `inference.provider` at its default, `anthropic`. Point `ANTHROPIC_BASE_URL` at the gateway's address, and put the credential that the gateway expects in `ANTHROPIC_API_KEY` or `ANTHROPIC_AUTH_TOKEN`.

*Does anything else apply?* Set `inference.provider` to `gateway` and pick a value for `inference.gateway.format`:

| What the gateway accepts | `inference.gateway.format` |
| --- | --- |
| Claude API requests, but with short-lived tokens, a credential in another header, or its own model IDs | `anthropic-messages` |
| Amazon Bedrock's InvokeModel format | `bedrock-invoke` |
| The `rawPredict` format of Claude Models on Google Cloud (Google managed) | `vertex-raw-predict` |

The choice affects what the gateway may do to requests. With the default provider, the gateway must add no `cache_control` breakpoints. With the `gateway` provider, it may add one at most. Going past either limit can make some turns fail.

Choosing `gateway` also means writing `inference.gateway.model_map`, which pairs every model ID that an agent can name with the ID that the gateway expects. Quote each value. The map has to be complete, because the server refuses any model that is missing from it:

```yaml
inference:
  gateway:
    model_map:
      claude-opus-5-6: "us.anthropic.claude-opus-5-6"
```